**What are the `workspace` and `usage_tier` spend limit scopes? I was going to watch `updated_at` on the tier one to catch changes.**

Both scope types in the Claude API's beta spend limits schema describe Claude Console organizations. A `workspace` scope selects a single workspace of a Console organization by its `workspace_id`. A `usage_tier` scope represents the monthly spend cap that Anthropic sets for a Console organization based on its usage tier, or a higher cap that Anthropic has granted. It is read-only.

Watching `updated_at` won't work there. For `usage_tier`, both `created_at` and `updated_at` hold the organization's creation time, so `amount` can move while `updated_at` stays fixed. Compare `amount` values instead.

These types appear in the response schema of List Effective Spend Limits, though that endpoint itself supports only Claude Enterprise organizations.